A bakery chain's ordering helper calls the Claude API at opening time and once more in the afternoon, with the same long supplier price list each time. The developer switched on the longer storage option, but both calls still process the list from scratch.

Claude prompt caching has two lifetimes, or TTLs: 5 minutes (the default) and 1 hour (`"ttl": "1h"` in `cache_control`). When requests sharing a prefix start more than an hour apart, both entries have expired before the next call, so neither TTL helps directly. The 1-hour option just charges its 2× write price for an entry that nobody reads.

Two choices remain. The bakery can re-warm (pre-warm) the cache on a schedule, so that an entry exists when the real request arrives. Or it can accept the cold miss, meaning the request finds no cached prefix and the price list is processed again.